**`--prune` in `ant apply`**

`--prune` removes Claude API resources whose files were deleted from an `ant apply` project (`ant` CLI 1.30.0 or later). Removal means archiving the resource, or deleting it in the case of a skill.

```bash
ant apply --prune
```

Without the flag, deleting a file leaves its resource in place and prints a warning. Renaming a file consequently declares a new resource, and the old one remains until you prune.